Kenji runs Claude Code on a Windows desktop and on a Linux laptop, and he copies notes from one session to the other by hand.

Cross-session messaging covers this. Claude Code 2.1.239 (August 21, 2026) made it available on Windows, so sessions across your machines can message each other with `SendMessage` and find each other with `ListAgents`, as on macOS and Linux.

Two other changes in that release help with addressing. `ListAgents` began telling a session its own name, which is the name peers use to message it, and `SendMessage` to that own name says so instead of answering "no agent named …". `ListAgents` and the `/list-agents` command also began listing live teammates. Earlier, only subagents and other sessions appeared, so a reachable teammate looked absent.